**How many tools does S&P - Deterministic Retrieval have? Any naming pattern?**

The plugin's Claude marketplace page lists 22 tools. Every name starts with `get_`, and most end in `_from_identifiers`, as in `get_prices_from_identifiers` and `get_mergers_from_identifiers`.

Five names lack that ending. Two of them are the short names at the top of the list, `get_latest` and `get_n_quarters_ago`. The remaining three are `get_transcript_from_key_dev_id`, `get_merger_info_from_transaction_id` and `get_advisors_for_company_in_transactions`. That leaves 17 tools with the `_from_identifiers` suffix for retrieving S&P Global data.